**Undoing an accidental plugin removal in Claude Tag**

A plugin dropped from several Bundles by mistake goes through the checks for added plugins again, and settings made since it was first added may now block it. If `not_available` or group settings stand in the way, write them down, clear them, add the plugin to every Bundle, and only then put them back. More members may have the plugin available while they're cleared. None of this works if your organization has a restriction on changes. These are the removed-plugin rules of the Claude Tag API, in beta for Claude Enterprise organizations only.